A museum is digitizing its collection and needs descriptions for 80,000 catalog records. The developer wrote a loop that sends one Claude API request after another at standard prices. Nobody is waiting on any single answer, since curators review the results in bulk later.

The Batch API suits this job. It handles large volumes of requests asynchronously, which means the work is processed without the caller waiting on each reply, and it gives a 50 percent discount on both input and output tokens.

For Claude Sonnet 4.6, standard prices are $3 per million input tokens and $15 per million output tokens, while batch prices are $1.50 and $7.50. A run with 40 million input tokens and 10 million output tokens costs $270 through the loop and $135 through the Batch API. Fast mode cannot be combined with batch processing.